**If I remove a marketplace from Claude Code, my installed plugins stay put, don't they? It's only the catalog I'm deleting.**

Don't count on that. Removing a plugin marketplace in Claude Code can uninstall the plugins you installed from it. To see what's at stake before anything changes, do the removal from the panel: run `/plugin` in a session, open the **Marketplaces** tab, select the marketplace, and choose **Remove marketplace**. That option lists the plugins in question before you confirm. The same caution applies to the command forms, `claude plugin marketplace remove <name>` in your shell and `/plugin marketplace remove <name>` in a session, since they remove the marketplace too.